A bootcamp instructor, Rafael, prepares shared lab machines where students practice with Claude Code. His course doesn't cover two of the slash commands, `/ship` and `/steward`, and until now he has just told students at the start of class not to type them.

One environment variable handles both. When `CLAUDE_CODE_DISABLE_SHIP` is `1`, Claude Code turns off `/ship` and `/steward` together. Despite the name mentioning only the first command, no second variable is needed for `/steward`.

Rafael wants this on every launch, so he uses the `env` key of `~/.claude/settings.json` on each machine:

```json
{
  "env": {
    "CLAUDE_CODE_DISABLE_SHIP": "1"
  }
}
```

Values in that file apply however `claude` is started. He also checks the installed version on the lab images, since the variable requires Claude Code v2.1.331 or later.